**Q: I have Claude Code sessions on two machines that message each other, with `isolatePeerMachines` in play. One runs in `bypassPermissions` mode, but I still get asked to approve messages going to the other machine. Why?**

That prompt is a cross-session messaging safeguard, and `bypassPermissions` doesn't remove it. The `isolatePeerMachines` approval prompt for messages to your sessions beyond this machine still appears, even though the mode disables most other permission prompts and safety checks.

You'll see the same prompt in interactive terminal plan-mode sessions where bypass permissions are available. Claude can edit files and run most shell commands there without asking, but the `isolatePeerMachines` prompt stays.